**Q: A teammate told me I have to create a fresh workspace before Terraform will work with Claude Models on Google Cloud (Anthropic managed). True?**

That's not required. With `platform = "google_cloud"`, the Anthropic Terraform provider can use the Default Workspace. You still need to supply its ID, because `workspace_id` is a required argument on this platform.

If you want a different workspace, there are two ways to get one. You can create it in the Claude Console, or you can create it with the `anthropic_workspace` resource in a separate Terraform configuration. Then set `workspace_id` to the new ID in the configuration that will use it. The Terraform route has a permission requirement: `anthropic_workspace` acts on your whole organization, so the account running it needs `roles/claude.admin`.